**A tool we switched off weeks ago is suddenly being called again. All I did was update the agent's permission settings. How?**

Most likely the update left out the `configs` entry that disabled the tool. In Claude Managed Agents on Amazon Bedrock (beta), an agent update replaces the agent's `tools` (C#, Go: `Tools`) with whatever the request contains.

A `configs` entry missing from the toolset you send is dropped. Its tool then follows the toolset's settings, and those settings include whether it's enabled, so a disabled tool can become enabled.

To fix this, read the agent, add the disabling entry back, and send everything in `tools` that should remain. Build later updates the same way, starting from the full contents. The fix doesn't reach existing sessions, so archive those and start new ones.